A live tutoring chat built on the Claude API may not be able to hold up the student while history gets summarized. Waiting is what the basic on-demand loop requires as it condenses the whole conversation. The alternative is to send the summary request, carry on, and swap in the block once it comes back, optionally leaving recent turns unsummarized too. This option of the beta on-demand feature is named compaction in the background.